**What does `requireMention` do in an iMessage group entry? Is tapping someone's @name in Messages enough to set it off?**

The highlighted @name does not count as a mention by itself. iMessage has no structured @mentions, so the iMessage plugin for Claude Code has nothing in `chat.db` that marks a message as a mention. A regex match is the only trigger.

When a group entry in `access.json` has `"requireMention": true`, the assistant responds only to messages that match `mentionPatterns`, the top-level list of regexes that count as a mention:

```jsonc
"groups": {
  "iMessage;+;chat123456789012345678": {
    "requireMention": true,
    "allowFrom": []
  }
},
"mentionPatterns": ["^claude\\b", "@assistant"],
```

With these patterns, a group message beginning with the word "claude" gets a response.